An organization admin can save a new template from which Smart Reports, aggregate analyses of the organization's Claude usage, are later started. That save leaves an entry in the Compliance API activity feed (`GET /v1/compliance/activities`). The entry always carries the template's ID in `template_id`, and its type is `claude_insights_report_template_created`.

```json
{
  "type": "claude_insights_report_template_created",
  "template_id": "itpl_01HX..."
}
```